An orchestra's developer has fetched Claude costs per project and, separately, the project usage lists. No field in one response has the same name as a field in the other, and a first merge attempt crashed on a missing label.

The keys differ on each side. In a Usage and Cost Analytics API report grouped by claude.ai project, each row carries `claude_project_id` inside `group`. In the Claude Enterprise Analytics API responses from Get Chat Project Usage (for `claude_proj_` IDs) and Get Project Usage (for `chan_` IDs), the matching field is `project_id`. Once a row is matched, `project_name` holds the readable name. Either endpoint can leave a project without a name, so the merge needs a fallback, such as displaying the ID. Rows whose project is `null` have nothing to match. Grouping by project is in beta, for Claude Enterprise organizations with access to project tags.